**Timestamps, email lists, fixed choices and lower bounds as Claude tool input**

Real tools take arguments of many shapes, and the Claude API calendar example has a notation for each one it needs:

- A timestamp is a string with `"format": "date-time"`.
- An address is a string with `"format": "email"`.
- Several addresses form a `"type": "array"` whose `items` describe one entry.
- A group of related settings is a nested `"type": "object"` with separate `properties`.
- A choice among repeat intervals is `"enum": ["daily", "weekly", "monthly"]`.
- A count of at least one is `"type": "integer"` with `"minimum": 1`.

All of these are JSON Schema keywords, written in the tool's `input_schema`.